Marta builds a research assistant for a travel agency on the Claude API. The assistant can open web pages, and she wants it to open links that come back from her own hotel lookup tool while ignoring links that travelers paste into the chat.

In the Claude API beta Messages reference, `BetaWebFetchURLSources` decides which sources add to the set of URLs that web fetch may fetch. Its `user_input` key is either `all` or `none`, so Marta picks `none`. The object also holds two tool filters, and each one takes one of four variants: `all`, `none`, `only` (just the results of the named tools) or `except` (every result apart from those of the named tools). Marta chooses `only` and names her hotel tool. Any tool she names there has to be declared in that request's `tools[]`.